A solo game developer starts a long task in Claude Code and goes to cook dinner. More than once he has returned to find Claude stopped at a multiple-choice question it asked shortly after he left.

The `askUserQuestionTimeout` setting fits this situation. It lets an unanswered `AskUserQuestion` dialog, the prompt where Claude asks you to pick among options, continue automatically after a stretch of idle time. When it does, it submits whatever options were already selected. The accepted values are `"60s"`, `"5m"`, `"10m"` and `"never"`. The default, `"never"`, leaves questions waiting until you answer. He can put this in his user settings:

```json
{
  "askUserQuestionTimeout": "5m"
}
```